**Our internal tools all follow a naming convention like `run_shell`. Can I register Claude's bash tool under that name, and what else does the definition need?**

The name isn't yours to choose for this tool. A bash tool definition in the Claude API has two required fields, `type` and `name`, and `name` must be exactly `bash`. The `type` field holds the tool version, currently `bash_20250124`. A complete definition looks like this:

```json
{"type": "bash_20250124", "name": "bash"}
```

When Claude asks for a command, the `tool_use` block in its response carries `"name": "bash"`. If your shell handler is called `run_shell` internally, have your code route calls named `bash` to it.